**Tracking stable, pinning, or going newer**

A runner image for a Claude Code self-hosted environment can follow releases in three ways. For reproducible builds, hard-code a version number. For a release ahead of the stable channel, such as one needed by a newly launched model, look up `latest` instead of `stable`. To follow stable, let the build look the number up each time, so the download layer picks up the newer binary after each stable release. All three set the `CLAUDE_CODE_VERSION` build argument:

```bash
docker build \
  --build-arg CLAUDE_CODE_VERSION="$(curl -fsSL https://downloads.claude.ai/claude-code-releases/stable)" \
  -t <your-registry>/claude-runner:latest .
```

Team and Enterprise plans have self-hosted environments in public beta.